**Writing the back-out plan before you set `none` on Amazon Bedrock**

A company that offers zero data retention (ZDR) to its customers through Amazon Bedrock sets the AWS account's retention mode to `none`. In that mode, Amazon Bedrock blocks any model that would store requests or responses. Because a model that you depend on could be blocked, prepare the way back first. This plan covers the `bedrock-runtime` endpoint; `bedrock-mantle` has a separate setting.

**Cases where the change doesn't start**

- The account doesn't have ZDR.
- The account or project serves Claude Fable, which `none` can block. Contact your Anthropic account team.
- A model that you checked has no `none` in its `allowed_modes`. Contact the account team.
- The account or a project is set up for Enterprise Frontier Safeguards, and you haven't yet asked the account team.

**The value to restore**

This AWS CLI command shows the current mode. Write the result down before changing anything:

```bash
aws bedrock get-account-data-retention --region us-east-1
```

**The change**

```bash
aws bedrock put-account-data-retention --mode none --region us-east-1
```

Both commands are repeated for each AWS region that you use.

**The trigger for backing out**

Some models might not have appeared in the earlier allowed-modes check on `bedrock-mantle`. Send each of them a test request now. An answer means that the account can use the model with ZDR, and nothing needs undoing for it. A `ValidationException` about the retention mode is the trigger.

**The back-out itself**

It has two parts, and both are required: set the mode that you wrote down again, and contact your Anthropic account team.